Priya is building a small internal web tool that sends a question to Claude Code and shows the answer. Her backend runs `claude -p`, waits for it to exit, and only then fills the answer box, so colleagues stare at a blank panel and assume the tool has frozen.

Claude Code's non-interactive mode, started with the `-p` flag, can deliver tokens as they're generated. Three flags work together for this: `--output-format stream-json`, `--verbose` and `--include-partial-messages`.

```bash
claude -p "Explain recursion" --output-format stream-json --verbose --include-partial-messages
```

The `stream-json` format is newline-delimited JSON, and every line of output is a JSON object that represents one event. Priya's backend can read the output line by line, parse each line on its own, and pass new text to the browser while Claude is still writing.